The approval button is finished on a film-production app that drafts call sheets, but the page that studios return to is an empty route with a TODO comment. The developer needs to know what belongs there and in what order.

In Linked billing, a Claude Platform OAuth beta that lets customers pay for Claude API requests, `auth.claude.com` sends the browser to your redirect URI after approval. Your back end then does four things:

1. Compare the callback's `state` with the stored value and confirm that `iss` is `https://identity.anthropic.com/users`. Stop on a missing or mismatched value.
2. Look for an `error` parameter, which means that no connection was made.
3. Exchange the code immediately, sending the PKCE code verifier, the original redirect URI and a client assertion. The code lasts 5 minutes.
4. Save the response, because the OAuth tokens are returned only once.